A developer at an online furniture retailer is scheduling a nightly job that records how much the store's Claude-powered shopping assistant costs. The company has a Claude Console organization, and she needs to know which credential to request from its administrator.

The job calls the Usage and Cost Analytics API on Claude Platform, a beta API whose credential depends on organization type. For a Claude Console organization, she uses a Console Admin API key or another Admin API credential, such as an access token with the `org:admin` scope.

With the SDK or the `ant` CLI, she puts the key in the `ANTHROPIC_API_KEY` environment variable. If she uses the access token, she sets `ANTHROPIC_AUTH_TOKEN` and unsets `ANTHROPIC_API_KEY`, since the key wins when both exist. The `read:analytics` key is the route for Claude Enterprise organizations.